**Q: Auto mode in Claude Code denied a tool call. Can a hook tell the model to try again? Mine returns `retry` and sometimes nothing changes.**

It can, with one exception that may explain what you see. The `PermissionDenied` hook event fires when auto mode denies a tool call, and that includes denials made without a classifier verdict. Returning JSON with `hookSpecificOutput.retry: true` tells the model that it may retry the denied call:

```json
{
  "hookSpecificOutput": {
    "hookEventName": "PermissionDenied",
    "retry": true
  }
}
```

Claude Code ignores `retry` when the classifier produced no verdict. In that case your hook still fires, but the field has no effect. Even when honored, `retry` permits a retry rather than performing one.